An oversized screenshot does not reach the model intact. According to Anthropic's computer use guide of May 13, 2026, which applies to the Claude 4.6 family and Claude Opus 4.7, images exceeding the API's internal size limits are shrunk first. The model picks its click positions from that degraded picture, yet the developer's harness still expects coordinates that match the original resolution. Those coordinates come back from Claude's Computer Use API in the space the developer specified through `display_width_px` and `display_height_px`.